At ten at night, a roofing company owner faces forty PDFs and half hopes Claude will just pick someone. She also has a former foreman vouching for an applicant, which appears on no resume.

The hiring-screener skill in Anthropic's small-business plugin produces an ordered, evidenced list of candidates. Its fair-screening reference is direct about the limit: "It does not hire anyone." The decision stays with the owner, because she holds context found in neither a resume nor a rubric (the job post's stated requirements). The reference names three kinds: a reference she trusts, how the role fits the crew, and what she saw in the interview.

The foreman's word is therefore hers to weigh. The value, as the reference describes it, is that an owner spends judgment on five well-evidenced candidates instead of on sorting forty PDFs at 10pm.